# Questions about MCP servers that Claude Code won't load or connect

**Why did Claude Code skip my server called `workspace`?**

That name is reserved. Claude Code holds back certain MCP server names, the names of its built-in servers among them, and doesn't load a server that takes one. It reports:

```text
"workspace" is a reserved MCP server name and was not loaded
```

Go to the place where the server is defined and give it another name, such as `my-workspace`.

**When does the "blocked by enterprise managed policy" message appear?**

Two actions in the `/mcp` menu can bring it up: selecting **Reconnect** on a server, and turning a disabled server on again. If a setting that restricts MCP servers blocks that server, Claude Code declines the connection and shows:

```text
MCP server <name> is blocked by enterprise managed policy
```

**Are these the same problem?**

They have separate causes. The reserved-name message concerns what the server is called, and a rename resolves it. The blocked message comes from a restricting setting, such as a `deniedMcpServers` entry that matches the server, and that setting has to be changed or removed.

**On an older version, Reconnect brought a blocked server back. Why?**

In Claude Code releases before v2.1.257, both **Reconnect** and re-enabling a server in `/mcp` could connect a server that had been blocked by a policy update arriving mid-session.